A meal-delivery startup runs several chat features on different Claude models. Before adding summaries that spare the newest exchanges, the developer checks whether each model qualifies.

Keep-tail compaction, which summarizes older turns and resends recent ones word for word, is in beta with the header `compact-2026-09-04`. On the Claude API's Messages API it supports:

- **Claude Fable:** 5.2, 5.1 and 5
- **Claude Mythos:** 5.2, 5.1, 5 and Mythos Preview
- **Claude Opus:** 5.6, 5.5, 5, 4.8, 4.7 and 4.6
- **Claude Sonnet:** 5.6, 5.5, 5 and 4.6
- **Claude Haiku:** 5.5

A feature using `claude-haiku-5-5`, `claude-sonnet-4-6` or `claude-opus-5-6` can therefore send its older messages with `"compaction": {"type": "summarize"}` and place the returned summary block before the kept turns. Amazon Bedrock and `bedrock-runtime` each support a subset of these models.